**For free-trial traffic we pay for ourselves, do I drop the customer's user profile ID so Linked billing doesn't charge them?**

Keep it. In Linked billing, the beta Claude Platform OAuth feature that lets you bill Claude API requests to a customer's Claude organization, the `anthropic-user-profile-id` header attributes usage to the customer's profile regardless of who pays. The payer comes from `billing_policy` in the request body. Your trial requests land on your own bill if you omit `billing_policy` or set its `bill_to` to `"self"`, and you still send them as your operator service account.

One exception applies: an organization that Anthropic has limited to billing customers can't pay for itself this way. The Claude API refuses such requests with `linked_billing_required`.